SAP MDK Server is a plugin in the Claude marketplace on claude.com. It is a Model Context Protocol (MCP) server, and its stated purpose is AI-assisted development of applications made with SAP Mobile Development Kit, abbreviated MDK. The listing summarizes it in one line: "Model Context Protocol (MCP) server for AI-assisted development of MDK applications."